**Q: I have bubblewrap in my conda environment and it's on my PATH. Is that enough for the old Claude Science desktop app on Linux?**

Being on your PATH isn't enough. The Claude Science desktop app runs its sandbox tools from system folders such as `/usr/bin` and `/usr/local/bin`, and it doesn't search your PATH. The sandbox needs bubblewrap 0.8.0 or later plus socat, and installing them for the whole system takes root or `sudo` access. Without administrator access, you have two options: ask your system administrator to install both, or approve a copy of your own, such as the one from conda.

The desktop app has closed, and Claude Science is now in Claude. Standalone access ended on December 16, 2026 (January 8, 2027 for Enterprise).